Members may report that Claude Desktop asks them to apply settings each time it starts on Claude for Government. In the moment, the user should read the Gateway base URL and choose **Allow** only when it sits on the agency's own Claude for Government host. The fleet-wide remedy belongs to the IT administrator, who ends the repeated prompt through machine-wide delivery of the bootstrap address, the address that connects the app to Claude for Government.